The head of IT at a furniture maker has run forecasting models for years and now wonders what a larger company worried about when it moved to newer, text-generating tools. L'Oréal's experience is on record in its Claude Platform case study. After years of developing and deploying traditional AI applications, L'Oréal began its generative AI journey in 2023. It needed to democratize AI capabilities across its global workforce while maintaining three things: security, governance and business value. One challenge stood out as key. Employees had to be able to access and analyze data without technical expertise, and without someone developing a custom dashboard for each inquiry. That need pointed L'Oréal toward conversational analytics, where staff ask data questions in natural language.